**Our team applied to host someone through the second Claude Corps cohort, and I'm trying to plan ahead. I've been telling colleagues the fellow wouldn't arrive until early 2027. Have I got that right?**

Yes. According to the webinar "Claude Corps Cohort 2: How to Become a Host Organization", a fellow starts at the host organization in late February 2027. The webinar lays out the Cohort 2 timeline as running from intake in October through to Basecamp and that late February 2027 start. Anthropic, CodePath and Social Finance present this sequence under the heading "The Claude Corps journey", and the webinar is available on demand for organizations that applied to host fellows.